Halfway through a long conversation, a brewery's inventory assistant stops accepting messages. It was configured months ago without errors, and no one touched its code. An administrator did, however, narrow the workspace's permitted processing locations that afternoon.

The agent runs on Claude Managed Agents (beta) and has an `inference_geo` pin in its `model` object. The API compares that pin with the workspace's `allowed_inference_geos` list at three moments: when the pin is set, when a session is created from the agent, and on every turn of the session. Once the list no longer allows the pin, new sessions can't be created from the agent, and running sessions refuse further turns.

Having been allowed originally gives a pin no exemption, because workspaces rely on these checks for compliance and data residency. The developer should compare the pin with the current list; a pin is changed by updating the agent's `model` object.